# Timeline: one Claude turn, from afternoon to next morning

A documentation service asks Claude Opus 4.8 on the Claude API for a full product manual, using Resumable Messages (beta, header `resumption-2026-10-08`). With this feature a turn can pause, return a resumption token, and continue later.

**14:00.** The service confirms its model. Claude Opus 4.8 and Claude 5 and later models are supported on the Claude API. An earlier model would accept the same request but could pause only right after a server tool call or result. On a cloud platform the supported list might be shorter.

**14:20.** The first response pauses at `max_tokens` with an `available` token. The service resumes.

**15:05.** After another pause, the service hits the daily cap it set for this turn. The cap exists because pauses can repeat many times, and each resuming request counts earlier output as input.

**15:06.** It stores the request, the complete blocks and the token just received. Had any response returned a `container`, the newest ID would be stored too. It also keeps the unfinished text, which matters if the turn must go on without a token.

**09:30, next day.** Fewer than 24 hours have passed, so the token hasn't expired. The service resumes.

**09:50.** The response stops at `end_turn` and isn't a `schema_enforcement_failed` case. Its `content` is added to the single `assistant` message that already holds yesterday's blocks.

**10:15.** An editor asks for a table of contents. That `user` message goes out with no resumption token.